A dynamic workflow in Claude Code is a JavaScript script, written by Claude and executed by a background runtime, that orchestrates many subagents at once. Because one run spawns so many agents, it can consume meaningfully more tokens than handling the identical task turn by turn in conversation. That consumption is not tracked separately: every run counts toward your plan's usage and its rate limits.